`system` and `tools` are the create-only fields of a Claude API message thread (beta). They belong on the create request, the one with `"thread": {"type": "create"}`, and any `cache_control` breakpoints on them go there as well. The thread keeps their values for later turns. A continue request must omit both keys entirely: including either one returns a 400 error, and setting it to `null` triggers the same error.